**Q: Could someone walk me through a realistic Agent SDK session? I figured every tool call counts as its own turn.**

It doesn't: one turn, meaning one pass through the agent loop, can hold several tool calls. Here is an example Claude Agent SDK session (TypeScript or Python) for "Fix the failing tests in auth.ts":

1. Claude calls `Bash` to run `npm test`, which shows three failures.
2. Claude calls `Read` on `auth.ts` and `auth.test.ts`.
3. Claude calls `Edit` to fix `auth.ts`, then `Bash` to re-run `npm test`, and the tests pass.
4. Claude gives a text-only response.

That makes four turns, three with tool calls and one final response. Turns 2 and 3 each contain two calls, and the SDK yields an `AssistantMessage` for each call.